**Can I just wait for Kubernetes to refresh `cma-environment` on its own? First time running self-hosted Claude Managed Agents.**

Waiting won't renew the environment key that the Helm charts stored in that Secret. Look up its expiry first:

```bash
kubectl -n cma describe secret cma-environment
```

When the expiry is within 60 days, run this from the top directory of the installed release's archive:

```bash
helm upgrade cma-server kubernetes/server/chart --namespace cma-server -f cma-server-values.yaml --wait
kubectl -n cma rollout restart deployment/cma-dispatcher
```

Each run of the server chart's `helm upgrade` stores a new key in the Secret only if the key expires within 60 days, so an earlier run stores no new key. Nothing else renews it. The restart makes the dispatcher, which polls the server for work, read the new key.